Nine dispatchers at a courier company share a route-advice tool that calls Claude under one developer's personal key. After Anthropic flags a prompt, the operations manager sees that developer's account on the record and assumes he typed it.

The record doesn't establish that. A message read from the Safety Cases API, a beta part of the Compliance API for investigating the Safety Cases that Anthropic sends, has an `actor` field. It holds at most one sender per message, and it is `null` when Anthropic recorded no sender. On Claude Platform, a personal key produces a `user_actor`, which identifies the account and not the person who wrote the prompt.

Finding the author depends on the company's own logs of message IDs. If the tool recorded which dispatcher's request produced each message ID, the developer looks up the flagged message's ID there.